When an AI agent needs to find and look through enterprise data assets kept in Cloud Data Governance and Catalog (CDGC), the Claude marketplace on claude.com lists a plugin made for that purpose. The plugin is an MCP server that gives agents a way to discover and explore what CDGC contains. Its name in the marketplace is Informatica Catalog Discovery.